**How do I loop over the items of a raw streaming response from Claude in C#?**

Call `Enumerate()` on the response and consume the result with `await foreach`. In the Anthropic C# SDK, the `WithRawResponse` prefix returns an object that exposes HTTP details such as the status code and headers. For a streaming call, `response.Enumerate()` deserializes that response to an `IAsyncEnumerable`:

```csharp
using System;
using Anthropic;
using Anthropic.Models.Messages;

AnthropicClient client = new();

MessageCreateParams parameters = new()
{
    MaxTokens = 1024,
    Messages = [new UserMessageParam { Content = "Tell me a short story" }],
    Model = Model.ClaudeOpus5_6,
};

var response = await client.WithRawResponse.Messages.CreateStreaming(parameters);
await foreach (var item in response.Enumerate())
{
    Console.WriteLine(item);
}
```

You await `CreateStreaming` once to obtain the raw response, and the loop then runs over what `Enumerate()` returns. Non-streaming raw responses use `await response.Deserialize()` for their typed result.